**Outside paths that older Claude Code versions didn't catch**

A symlink's destination played no part in how older Claude Code builds checked the paths a plugin declares: only the spelling was examined until v2.1.257. Another gap existed until v2.1.251, when a marketplace entry could declare a `commands` path pointing outside the plugin directory and Claude Code would still load it. Current versions drop such a path, except for symlinks that the marketplace symlink rules allow, and report it as "path escapes plugin directory".